**Q: Our product lead thinks that if a feature clashes with our privacy policy, the claude-for-legal triage will still say something like "proceed with caution." I told him it returns a hard stop. Who's right?**

You are, provided the conflict is direct. The use-case-triage skill in Anthropic's privacy-legal plugin sorts activities into PROCEED, PIA REQUIRED, DPIA MANDATORY or STOP, where a PIA is a privacy impact assessment and a DPIA is a data protection impact assessment. When an activity directly conflicts with the privacy policy, the skill tells Claude to classify it as STOP, and it explicitly rules out "proceed with caution." Its reason is that the conflict has to be resolved before the activity goes ahead, either through an update to the policy or through a redesign of the activity.